**Where tool content the Anthropic API rejects comes from**

Whether Claude Code cleans a saved session depends on the connection. Through a proxy or on another provider, the history loads unchanged; with a direct connection to the Anthropic API, v2.1.246 and later take out tool content that API doesn't accept. The content ended up in the session file because a service other than the Anthropic API replied in the API's format. Typically that service is a third-party proxy translating a different provider's tool calls, configured with the `ANTHROPIC_BASE_URL` environment variable.